General availability of the Files and Skills APIs reached Go programs through release 1.65.0 of `anthropic-sdk-go`, dated 2026-08-19, which also delivered the computer use and browser use toolsets. A team that needed to configure web search for Claude Managed Agents, or needed memory in a self-hosted sandbox, had to move one version further: those two additions shipped later in the sequence, in 1.66.0, published on the same day.